**Memory limit** and **Processor limit** are the settings that raise the resources of the virtual machine in which Claude Science runs code by default on a Mac or Windows PC. In the Claude desktop app, open a chat that uses your computer, select the computer icon (**Compute**) at the top right, and select your computer under **Remote compute**. Choose the two limits, then restart the app. If you need more than they allow, connect a server, lab machine, or cluster.